**Do Windows allow rules need updating for Claude Desktop?**

Whether an administrator had to act depended on how the rule identified Claude. Allowing it by publisher required no change, because the publisher stayed the same. Pinning the specific certificate did require work, namely adding the new certificate alongside the existing one. The trigger was Claude Desktop v2.37337.1 on 2026-10-13, which moved signing of the Windows app and its installer to a renewed certificate.